**Three ways a system prompt leaves an agent without guidance**

An agent told only to "Provide a report" has no format to follow. One told to "Analyze the code and provide feedback" has no method for doing the analysis, and a responsibility like "Be helpful" is too unspecific to steer behavior. These failures are called undefined output, missing process steps and vague responsibilities, and they make up the Common Pitfalls of `system-prompt-design.md`, the system prompt guide in the plugin-dev plugin of anthropics/claude-plugins-official.